# A conversation on a new engineer's first day

*A new engineer and a platform lead discuss memory stores for Claude Managed Agents sessions that run in self-hosted sandboxes, where the team's own worker downloads each store and syncs the agent's changes back.*

**Engineer:** Is there a model on which this has left beta?

**Lead:** There isn't. Memory stores in self-hosted sandboxes are in beta on every model. You reach them on the Claude API, through Managed Agents, and the required beta header is `managed-agents-2026-04-01`.

**Engineer:** The sandboxes run on our machines. I assumed that made the setup eligible for zero data retention.

**Lead:** Self-hosting alone doesn't do that. Managed Agents is not eligible for zero data retention, or ZDR. There is one exception, which is self-hosted Managed Agents under Legacy ZDR.

**Engineer:** What happens to a session's transcript after the work ends?

**Lead:** It stays. A session is a stateful resource, and its transcript persists until you delete it.

**Engineer:** And HIPAA? Does the memory feature have its own status?

**Lead:** It shares the status of the whole product. Managed Agents is not eligible for HIPAA, and that covers every Managed Agents sub-feature, memory stores in self-hosted sandboxes included. The Legacy ZDR exception concerns ZDR only.

**Engineer:** Which endpoints should I list on the wiki page?

**Lead:** Three of them. The ZDR and HIPAA status applies to `/v1/agents`, `/v1/sessions` and `/v1/environments`.